Some Claude Desktop deployments use an MDM profile that contains nothing but bootstrap keys instead of the organization's complete configuration. Such a profile is smaller in content, yet it goes through the same process as a full one: it is exported, then pushed to devices with the organization's device management tool. A profile is reduced this way when configuration is delivered from a bootstrap server rather than entirely through MDM.